**Q: Is `org_directory_resync_started` the event that shows when directory sync was turned on for our org?**

No, activation has its own type. In the Compliance API activity feed, `org_directory_sync_activated` records that organization directory sync was activated, whereas `org_directory_resync_started` records that a resync run was started. To pull the activation entries, filter by type:

```
GET /v1/compliance/activities?activity_types[]=org_directory_sync_activated
```

The activation activity has no `resync_uuid` and no other fields specific to it. It includes an `actor`, along with the optional `type`, `id`, `created_at`, `organization_id` and `organization_uuid` fields.